The takedown skill of the ip-legal plugin (anthropics/claude-for-legal) produces the content of a DMCA takedown notice and does not submit it. It notes that most service providers publish a preferred form or web intake, and gives YouTube's Content ID / Copyright webform, the Twitter/X copyright report and GitHub's DMCA repo as examples. Claude is told to state in the output which intake path the named provider expects, and the user then submits the notice through that path.